**Q: We've been running Claude Tag triage for a little while. Where is it getting its answers, and does the routing improve or stay the same?**

Triage answers come from what your Slack channel has already settled. That means two things: the channel memory, where saved items such as the standing triage role apply across everyone's threads, and the channel's own past threads.

Routing does improve. It gets more accurate as corrections land in channel memory, so if Claude sends a request to the wrong owner, a correction saved there is what sharpens later routing.